`$client->messages->batches->results()` is a call that the Claude PHP SDK doesn't offer. The only results method for a message batch, meaning a set of Claude API requests submitted together, is `resultsStream()`. It takes the batch's ID, and its return value is walked with `foreach`, one result entry per iteration. Code written against `results()` has to be changed to this form:

```php
foreach ($client->messages->batches->resultsStream($batch->id) as $entry) {
    echo $entry->customID, "\n";
}
```